`thread.messages` shows how to retry after `send()` or `stream()` fails on a message thread (beta) in the Anthropic Python SDK. If it has grown since before the call, the thread kept your message: call `send()` with no messages, as sending it again would repeat it. If not, make the same call again. A retry can resend the whole history, so pass strings and lists rather than open files, generators or paths that change.

```python
message = {"role": "user", "content": "It's been two weeks."}
before = len(thread.messages)
try:
    reply = thread.send(message)
except Exception:
    if len(thread.messages) > before:
        reply = thread.send()
    else:
        reply = thread.send(message)
```